**Deriving feature-based hours without a CAD connection**

Hours can still come from a part's features even when Fusion is unavailable, provided an estimator confirms a list of those features at Gate 3, the review stop before pricing. To make that possible, Claude offers a list already filled in from intake's reading of the drawing (paths C2 and B) or of the written specs (path A), showing view, zone and reading basis for every feature. It is tagged `origin: hand_entered`, `cad_backend: none` and `document_integrity: not_applicable`, and reviewed the same way a model would be. In the `rfq-to-quote` skill of the Claude for Manufacturing plugin, this is called the hand-entered feature list.